**To run the single agent loop kit against my own agents, I put the skill in my agent repo, not my code in the kit's repo. Have I got that the right way round?**

Yes, that is the intended direction. According to the CLAUDE.md in anthropics/single-agent-loop-kit, when someone wants to apply the kit to their own system, its Claude Code skill belongs in that person's agent repository and not in the kit's. The skill is the contents of the kit's `skill/` directory. The instructions for this are in the kit's `README.md`, under the heading "Use it on your own system", and CLAUDE.md tells Claude to send people there when they ask.